Whenever a build breaks, a triage bot reads the logs, runs a few lookups and posts a probable cause in the team's chat. The developer has polished the prompt for a week, yet the Claude Fable 5.2 bot still takes longer and makes more lookups than the team wants.

Wording is only one of the controls here. The effort level on Claude Fable 5.2 sets four things: how much the model thinks, how many tool calls it makes, how long a turn takes, and how many tokens it uses. Tool calls and turn time are exactly what this team is complaining about.

The `effort` value takes one of five levels: `low`, `medium`, `high`, `xhigh`, or `max`. It should be tuned alongside the prompt, so the developer tests prompt revisions and effort levels together on past build failures.